`"failIfUnavailable": True` in the Python Agent SDK's sandbox settings makes `query()` raise a `ResultError` when the sandbox fails its startup check, in place of the default of running commands unsandboxed. Handle it by wrapping the `async for` loop in a `try` block and reading the reason from the exception's `errors` list. Catching `ResultError` takes SDK version 0.2.140 or later.

```python
from claude_agent_sdk import query, ClaudeAgentOptions, ResultError


async def main():
    try:
        async for message in query(
            prompt="Build and test my project",
            options=ClaudeAgentOptions(
                sandbox={"enabled": True, "failIfUnavailable": True}
            ),
        ):
            print(message)
    except ResultError as e:
        print(e.errors)
```